Keeping an MCP tunnel's connection token out of the access logs of intermediaries is the reason that one Claude Admin API call for retrieving a value is made with `POST`. That call goes to `/v1/organizations/tunnels/{tunnel_id}/reveal_token` and is named Reveal Tunnel Token. Anthropic has deprecated it: removal comes after a migration window, and new integrations should use `/v1/tunnels` on the Claude API.